**Walk Versus Run in the Deploy and Maintain Stages**

In "The path to an AI-native SDLC", Anthropic separates Walk, where people approve, from Run, where people set limits and policies. The two last stages of the lifecycle show the difference clearly. Deploy suffers from slow CI and more PRs than people can review; Maintain suffers from incidents waiting for a responder and vulnerabilities appearing between scans.

| | Walk | Run |
|---|---|---|
| Deploy: CI | Claude helps diagnose CI failures. | Test impact analysis chooses which tests run on each PR. |
| Deploy: PR follow-up | Engineers run a slash command like /ship to open a PR and have Claude work on review comments and failed checks. | PR Steward (beta) works on review feedback and failed CI checks. |
| Deploy: approval | Claude reviews every PR using the team's REVIEW.md, and a code owner approves every PR. | Claude Approvals (beta) uses team-set rules and risk levels to decide who must approve each change and when Claude can approve it. |
| Maintain: incidents | A script starts Claude with read-only access when a metric leaves its normal range. Claude investigates and writes an intent.md. | For serious problems, Claude can open a PR for review or start a pre-approved runbook. Claude Tag responds first in Slack. |

People keep specific controls at both levels. At Walk in Deploy, a hook blocks Claude's Bash deploy commands until a release manager approves. At Walk in Maintain, the service owner or on-call engineer decides whether to fix the problem now, schedule it or dismiss it, and Claude Security (beta) scans code regularly, checks its findings and suggests patches that people review. At Run in Maintain, people guide Claude Tag and authorize its actions, and teams add an eval for each incident fixed and each vulnerability type found.